Before a research group lets an AI agent operate a machine, its system administrator wants a checklist for the environment: where the agent runs, what it can see, and where it can go online.

The README of the Anthropic Computer Use Demo (anthropics/claude-quickstarts) suggests precautions to consider for minimizing the risks of computer use, the beta feature in which Claude controls a desktop. Three concern setup, each with a stated reason:

- Use a dedicated virtual machine or container with minimal privileges, to prevent direct system attacks or accidents.
- Avoid giving the model access to sensitive data, such as account login information, to prevent information theft.
- Limit internet access to an allowlist of domains, to reduce exposure to malicious content.

The administrator would provision a separate low-privilege container, keep logins out of it, and list the permitted domains.